Suggesting a calendar event or an email draft is covered by two tools available to Claude, `suggest_calendar_event` and `suggest_email_draft`. Listing the users of a workspace is covered by `list_workspace_users`, and there is also a tool named simply `myself`. All four appear in the tool list of Grain, a product in the Claude marketplace that captures and transcribes meetings on Meet, Zoom, Teams, Slack and more, according to its listing.